**Five mistaken beliefs about paying for server-side fallback**

Server-side fallback is the Claude Platform beta feature that sends a refused request to another model and returns one response. It is offered on the Claude API and on Claude Models on Google Cloud (Anthropic managed).

**"The retry carries a surcharge."** It doesn't. Nothing is added for the feature, and each attempt is charged at the prices of the model that performed it.

**"All tokens are priced at the rate of the model I requested."** Pricing follows the attempt. If `claude-fable-5-1` declines and another model answers, the answer is charged at the answering model's prices.

**"Top-level `usage` is the request's total."** Those counts belong solely to the attempt that produced the returned message, and the API never merges tokens from different models into them. The attempt-by-attempt record is `usage.iterations`, so a cost calculation starts there.

**"Every token is counted once."** Streaming is the exception. When the first model has written text before the handoff, that text is included in its output tokens and shows up again in the input tokens of the fallback model. Seeing it in both entries is expected.

**"After a fallback, later turns should drop the `fallbacks` field."** Keeping the field is the way to control spend. With `fallbacks` present on later turns, sticky routing skips the first model. That first attempt would likely be declined, and skipping it means that you aren't charged for it.